A developer writing the cost estimator for an e-learning authoring tool applies only the largest adjustment to each Claude request and ignores the rest. Estimates keep missing whenever a request uses two pricing options together.

Claude's pricing modifiers combine. Prompt caching multipliers, which set the price of cache writes and cache reads, stack with the Batch API's 50 percent discount and with data residency pricing, the 1.1x multiplier for US-only inference on Claude 4.6 and later models. Fast mode, the premium option for faster output, has its own prices, and both the caching multipliers and the data residency multiplier apply on top of them.

Take Claude Opus 5.5 in fast mode at $8 per million input tokens. A 5-minute cache write at 1.25x comes to $10, and US-only inference raises that to $11. The estimator needs no case for fast mode plus the Batch API, which can't be combined.